`tool_removal` is the block that withdraws a tool partway through a Claude API conversation under the `inline-tools-2026-09-15` beta. It names the tool by reference and is sent inside a `role: "system"` message appended to the history. The `tools` array is not touched: it stays exactly as the first request sent it. Because the withdrawal is an appended message and nothing earlier moves, thinking blocks from previous turns still pass the preserved thinking check, which requires the conversation before each block to be unchanged.